**Q: In the "Ship Your First Managed Agent" workshop, I assume the `postmortem-report` skill ships with a PDF template and ready-made chart code. Is that how the report gets built?**

No. The `postmortem-report` skill, which Claude Code attaches in Part 4 of Anthropic's workshop, only says what a postmortem must contain. Building the document is left to the agent. It writes its own code and runs it in the sandbox, the cloud container that Claude Managed Agents gives it, and that code produces the PDF. The charts in the report are computed by the agent from the workshop's log, `app.log`. So the skill sets the required content, and the agent's own code handles the layout and the charts.